**The Life of an AI Pilot, Stage by Stage**

In "Step 2: Launch a pilot," Chapter 03 of its Enterprise AI Transformation Guide, Anthropic describes successful pilots as ones that deliver quick wins while building organizational capability. Its advice is to choose projects carefully, showcase cross-functional potential, and learn rigorously from every experiment. Parts of that advice apply at different points in a pilot's life.

**Before selection.** Candidates are evaluated against clear ROI (return on investment), the first of the guide's two critical guidelines. The evaluation covers business impact in specific terms like time savings or cost reduction, technical feasibility, user receptivity or process disruption, and the resources required, which include implementation effort as well as technology costs.

**After the pilot is agreed.** The team is structured with clear roles and dedicated time commitments. Anthropic advises against handing AI to already-stretched resources as an additional responsibility.

**During implementation.** Teams may discover further applications, and the resulting scope creep threatens the schedule. The discipline the guide recommends is to write those ideas into a "next phase" backlog instead of enlarging the current work, so that the timeline holds and the ideas survive.

**After the pilot concludes.** A post-mortem, meaning a review of what unfolded and why, begins with the numbers and then moves beyond surface metrics. The guide says "anecdotal" proof points are often more informative. Its examples are moments when users discovered unexpected benefits, friction points that emerged in practice, and workarounds that teams invented when the technology didn't quite fit their workflow.